**Ports, mounts and API key for the Claude Computer-Use Demo container**

Four ports are published when the Computer-Use Demo from anthropics/claude-quickstarts runs in Docker: 5900, 8501, 6080 and 8080. Two directories are mounted as well. The local `computer_use_demo` folder maps to `/home/computeruse/computer_use_demo/`, and `$HOME/.anthropic` maps to `/home/computeruse/.anthropic`. The API key arrives through the `ANTHROPIC_API_KEY` environment variable. The repository's CLAUDE.md combines these settings in one command that starts the `computer-use-demo:local` image:

```bash
docker run -e ANTHROPIC_API_KEY=$ANTHROPIC_API_KEY -v $(pwd)/computer_use_demo:/home/computeruse/computer_use_demo/ -v $HOME/.anthropic:/home/computeruse/.anthropic -p 5900:5900 -p 8501:8501 -p 6080:6080 -p 8080:8080 -it computer-use-demo:local
```